A hiking club's chat bot receives links to trail photos. Its developer has been gluing each link onto the end of the question and sending the result to Claude as one sentence, hoping that counts as showing the picture.

Vision in the Claude Messages API asks for a different shape. Where a text-only call sets `content` to a plain string, an image call sets it to a list of blocks: one `image` block, one `text` block. A full request with the Python SDK and `claude-opus-5-6`:

```python
import anthropic

message = anthropic.Anthropic().messages.create(
    model="claude-opus-5-6",
    max_tokens=1024,
    messages=[{
        "role": "user",
        "content": [
            {"type": "image", "source": {"type": "url", "url": image_url}},
            {"type": "text", "text": "What is in the above image?"},
        ],
    }],
)
print(message)
```

Here `image_url` is the trail photo's address, delivered through the `url` source type. The method, `model` and `max_tokens` are used just as in a text request, so the bot's change is confined to `content`.